# Troubleshooting: a staff member can't use Claude for Government

Match the symptom to one of the cases below.

## A new employee cannot sign in

**Possible cause:** No routing rule matches this person. Routing rules decide which organization, meaning which group of users sharing seats and policies, each person joins. A new person whom no rule matches is unable to sign in.

**Fix:** Add a routing rule that covers the person. Be careful when editing rules for this purpose, because a rule change can also move people who already have an account.

## Sign-in works, but the person cannot send messages to Claude

**Possible cause:** The user has no seat tier. The seat tier determines which models a user can use and how much. Without one, the user can sign in and view their account but cannot message Claude.

**Fix:** Give the user a seat tier. Changing the role addresses a different matter, since the role decides what a user can manage.

## The person is trying to use Claude on a phone app

**Cause:** Claude for Government isn't available in the Claude mobile apps.

**Fix:** Direct the person to one of the Claude apps that the agency makes available, such as Claude Desktop.

## The person cannot find the portal

**Possible cause:** The path is missing from the address.

**Fix:** Open a browser and go to the agency's Claude for Government address followed by `/gateway`.